Claude Haiku 5.5's `thinking` blocks, which hold the reasoning it produced in earlier turns, are read by six other models: Claude Opus 5.5, Claude Sonnet 5.5, Claude Fable 5.2, Claude Mythos 5.2, Claude Opus 5.6 and Claude Sonnet 5.6. Apart from Claude Haiku 5.5 itself, no model outside that list reads them. Model switches work the same way on every platform, so each of the six reads the blocks wherever both models are offered, Amazon Bedrock and Microsoft Foundry included.